**When to add the tool for idle periods**

Tomás maintains a data-pipeline assistant in which only some conversations start a slow warehouse export. He plans to keep the tool list short and add an idling tool later, only when an export is actually in progress.

In the Claude beta Messages API, that idling tool is the wait tool, which the model calls when it has nothing to do until a running tool call has a result. It should be declared from the first request of the conversation, so that `tools` does not change midway:

```json
{"type": "wait_20261101", "name": "wait"}
```

At a certain point the declaration becomes mandatory. Once `messages` holds a `tool_result` whose `status` is `running`, or a later result for that same call, the request must declare the wait tool. Tomás therefore includes it from the start and leaves it in after the export finishes.